**Effort level and the likelihood of thinking**

Raising `effort` in the Claude API makes Claude quicker to think and makes the thinking run longer. Lowering it lets Claude answer simpler problems with no thinking at all. This holds for effort-capable models with thinking active, for example Claude Sonnet 5.5 under adaptive thinking. Tool-use loops add an exception that no level removes: a follow-up request whose only job is to process tool results may come back without thinking, even at a high setting. A high level therefore raises the tendency to think without guaranteeing it on each request.